**Two ways a Claude Sonnet 5.6 request can be rejected with a 400**

A 400 is an error status that the Claude API can send back in place of a model reply. For Claude Sonnet 5.6 (`claude-sonnet-5-6`), two separate families of causes deserve attention. One comes from how a single request is configured, and the other comes from how a conversation's history is handled across turns.

*Configuration.* Some settings can draw a 400 on this model. Examples include forced tool use (requiring the model to call a tool), prefill (supplying the opening words of the assistant's reply yourself), and sampling parameters (settings that adjust how output tokens are chosen). These three are examples and not a complete inventory. The "Request requirements" part of the Claude Sonnet 5.6 migration guide is the place to check them: https://platform.claude.com/docs/en/models/sonnet-5-6/migration-guide#request-requirements.

*History.* Adaptive thinking, in which the model decides how much to think, is always on for Claude Sonnet 5.6, and the effort parameter steers its depth. Thinking blocks are the parts of a response that hold that thinking. When an application sends them back to the API and has also edited earlier turns of the conversation, the request can return a 400. The topic is called preserved thinking, and it is explained at https://platform.claude.com/docs/en/build-with-claude/preserved-thinking.

The distinction helps in diagnosis. If the very first request of a conversation fails, there are no earlier turns to have edited, so the settings are the thing to inspect. If a conversation runs for several turns and then fails just after the application rewrites an old message while returning thinking blocks, preserved thinking is the more likely explanation.